**`fallbacks` in Claude API batch requests**

`fallbacks`, the request setting associated with server-side fallback, is not accepted in Claude API batches. How the problem surfaces depends on whether a `server-side-fallback` beta is in use. With such a beta, creating the batch fails with a 400 error, and the error names the request. Without one, the request that set `fallbacks` comes back as an errored result. Neither path gives a batched request a fallback model through this setting.